Marisol writes a monthly summary of tooling changes for her department. Her draft says that a GitHub link to Claude was "deleted" one day and "created" another, and she isn't sure those words describe what happened.

The type names in the Compliance API activity feed need a small translation. `GET /v1/compliance/activities` uses three types for GitHub integrations:

- `claude_github_integration_created` means a GitHub integration was enabled for the organization.
- `claude_github_integration_deleted` means a GitHub integration was disabled for the organization.
- `claude_github_integration_updated` means an integration's configuration was updated.

Marisol's summary should therefore say "enabled" for the first type and "disabled" for the second. To collect all three, she passes each one as a value of the `activity_types[]` query parameter, which cannot be combined with `exclude_activity_types[]`.